**How to start an audit-prep task with Claude Cowork**

These steps set up Claude Cowork in the Claude desktop app to organize documents for a compliance audit.

1. **Open a task.** Download Claude Desktop and start a new task.

2. **Share the documents.** Give Claude access to the folder that holds your audit documents. To hand over particular files instead, add them individually with the + button.

3. **Write the prompt.** State what you want done, along with the audit scope and period. For a SOC 2 audit, it could read:

```
I need to organize the documents in this folder before the auditors arrive:
- Rename files with clear titles showing document type, effective date,
  and which control area they cover
- Group by control category (Access Control, Change Management,
  Incident Response, etc.)
- Flag any control areas where we seem to have gaps in documentation

Our audit scope covers security, availability, and confidentiality.
The audit period is January through December 2024.
```

4. **Decide whether to see the plan first.** If you want to review the approach before the work begins, add a line to the prompt asking Claude to share its plan and wait for your OK.

5. **Answer any questions.** Claude may ask about your audit scope and requirements after the first prompt. Your replies let it work more independently, and the results come back closer to finished.

6. **Follow progress.** Claude may then list its steps and mark each one done as it goes.